Following an old blog tutorial, a hobbyist building an escape-room puzzle checker copies a request that reserves a fixed number of tokens for reasoning, then points it at Claude Haiku 5.5.

The tutorial shows manual extended thinking: `thinking.type` set to "enabled", paired with `budget_tokens`. That mode belongs to earlier Claude models. It is deprecated on Claude Opus 4.6 and Claude Sonnet 4.6, and later models do not accept it. Claude Haiku 5.5, Claude Sonnet 5.6, Claude Opus 5.6 and Claude Fable 5.2 all fall in the group that does not take it.

The hobbyist removes the "enabled" setting and `budget_tokens` from the request. These four models use adaptive thinking instead, where the model decides how much to think and the effort parameter steers it. On Claude Haiku 5.5, effort defaults to `medium` on the Claude API.